A bootcamp instructor demonstrates Claude Code on a projector with three helpers: one tests, one reviews, and one writes docs. Students in the back row lose track of which helper is doing what. Each helper is a custom subagent with its own file, and the optional `color` frontmatter field sets the display color used for it in the task list and the transcript.

```yaml
---
name: test-runner
description: Runs the test suite and summarizes failures
color: green
---
```

Eight values are accepted: `red`, `blue`, `green`, `yellow`, `purple`, `orange`, `pink`, and `cyan`. The instructor gives the tester `green`, the reviewer `purple`, and the docs writer `orange`, adding one `color` line between the `---` markers at the top of each subagent file.